Margin at Clear Street is the subject of five tools that Claude can use. Four begin with `get`: `get_regt_margin`, `get_portfolio_margin`, `get_portfolio_margin_details` and `get_market_maker_margin`. The fifth begins with `create` and names a simulation; in full it reads:

```
studio-public-api.create_regt_margin_simulation
```

The other four take the same `studio-public-api.` prefix. These margin tools appear in the Claude marketplace listing for the Clear Street Studio connector.